Claude in Excel is useful beyond validating ASC 606 revenue recognition models. The same conversational approach works for any multi-sheet model in which the user needs to understand the structure, catch problems or extend what has already been built. Budgets, forecasts and audit workpapers are all examples of workbooks that fit.